**When credentials end up in a plaintext file**

A developer working on a host with no OS keychain may find credentials sitting unencrypted on disk without having chosen that. This is the automatic fallback in MCP Inspector v2. The keychain is the first choice for secrets, and a file takes over when no keychain is available. The contents stay plaintext unless a key is supplied, so anyone running the Inspector on such a host should provide one.